**Q: I've built up a dozen projects in Claude chat. Can I select them all and pull them into Cowork in one go?**

No, bulk upload isn't supported, so you import one chat project at a time.

When creating a project in Claude Cowork, choose "Import from project." A field labeled "Search projects in Chat…" appears. Clicking into it opens a drop-down of your recent projects, and you can also use it to search all of your projects. Select the one you want, give the new Cowork project a name, and pick a location on your computer to save it. Clicking "Create" transfers the files and instructions from the existing Claude project and makes the new Cowork project. Repeat those steps for each of the remaining projects.